A real-estate listing tool queues the agent's requested actions for an office manager to approve. A manager presses Stop, then comes back to a request still on screen, and the developer wonders whether that request is live.

It may be closed already. In a Claude Managed Agents (beta) session with async tools, the agent calls its tools from scripts that it writes, and it can continue while a call waits for an answer. A `user.interrupt` event affects those scripts too: on the session threads that it reaches, the interrupt ends the unfinished scripts and closes their calls.

That matters for custom tools, which run in your own system. A simple loop that waits for approval and then executes the tool will still run it even when the call closed in the meantime. The approval queue should account for calls that an interrupt closed.